Leila's host application connects to many MCP servers. Some let her check on long jobs and others simply answer when finished, and she keeps a hand-written list of which is which.

The race pattern in the Model Context Protocol proposal SEP-1686 (created 2025-10-20) replaces such a list. The client waits for both the original response and the `notifications/tasks/created` notification. If the server doesn't support tasks, no notification arrives and the original response wins. If it does, the notification typically arrives first or about simultaneously, and polling begins. In non-normative TypeScript pseudocode written against the v1 SDKs:

```typescript
return Promise.any([
  result, // Blocks for result
  (async () => {
    // Blocks for a notifications/tasks/created with the provided task ID
    await this.protocol.waitForTask(this.taskId);
    return await taskHandler(this.taskId);
  })(),
]);
```

Here `taskHandler` polls the task until it finishes. SEP-1686 is a historical record of the experimental `2025-11-25` tasks feature.